`environment_id` is a required input when a developer creates a session in Claude Managed Agents. It points to an environment, a reusable configuration template from which the session's container is built in Anthropic's infrastructure. Because a session cannot be created without this identifier, an environment has to exist first. One environment can be referenced again by later sessions, since it is a template.